**Q: On my personal Pro account I added custom connectors myself. Now my company has me on Claude Team, and I figured it'd work the same way. Doesn't it?**

It works differently. On Team and Enterprise plans, an Owner adds a custom connector (a remote Model Context Protocol, or MCP, server added by its URL) for the whole organization. Members then connect to it with their own accounts. Enterprise plans allow one more group to add it: members whose custom role includes managing the organization's libraries. Without one of those roles, you can't add a custom connector yourself. Since you're on Team, ask an Owner to add it, and then look for it in your list of connectors, labeled as custom.